The Admin API's workspace list is the tool for finding which Claude Platform workspaces have a given end customer's user profile attached. It needs admin access. Read all of the pages, and match the profile's `uprof_` ID against each workspace's `user_profile_id` value. On Claude Platform on AWS, repeat the listing for each AWS account and each region you use. Every match has to be archived before the user profile can be deleted.